Pelanor's FinOps platform has Claude monitor automatically for cloud cost anomalies and generate detailed explanations without being asked. When costs spike, customers receive clear reports covering exactly what happened, why it happened and who to contact. Anthropic's case study says this eliminates the need for manual root cause analysis. Pelanor built its platform on Claude after evaluating Claude 3 Opus and went on to adopt Claude 4 Opus.